# Code review: a two-request Message Batch

A teammate proposed this body for the beta `POST /v1/messages/batches` endpoint of the Claude API. `MODEL_ID` is a placeholder.

```json
{
  "requests": [
    {
      "custom_id": "quiz.1",
      "params": {
        "model": "MODEL_ID",
        "max_tokens": 64,
        "billing_policy": {"type": "billing_policy", "bill_to": "user_profile"},
        "messages": [{"role": "user", "content": [{"type": "text", "text": "Hello, Claude"}]}]
      }
    },
    {
      "custom_id": "quiz.1",
      "params": {
        "model": "MODEL_ID",
        "max_tokens": 64,
        "messages": [{"role": "user", "content": "Hello, Claude"}]
      }
    }
  ]
}
```

**Blocking: `custom_id`.** Both requests use `quiz.1`, which has two faults. The ID must be unique within the batch, and the period is outside the allowed pattern `^[a-zA-Z0-9_-]{1,64}$`. Use `quiz-1` and `quiz-2`. We need distinct IDs to match results to requests, since results may arrive out of request order.

**Blocking: `billing_policy`.** Message Batches does not currently support billing the customer behind a user profile. The first request would get an `errored` result with an `invalid_request_error`. Nobody would be billed for it, and the rest of the batch would run as usual. Remove the field or send `"bill_to": "self"`.

**Fine as written: `content`.** The two requests send the same message. A plain string is shorthand for an array with one block of type `"text"`. Pick one style if you want consistency.

**On the follow-up proposal.** You suggested adding `context_management` and `compaction` to the same `params`. The optional `context_management` parameter controls how Claude manages context across multiple requests, for example whether to clear function results. It cannot be combined with `compaction`, the setting for summarizing a conversation, so a request can carry only one of them.